The developer of a podcast publishing tool has an agent that renames a single uploaded audio file to match the episode title. Having seen delegation speed up bigger jobs, she wonders whether a helper agent should handle the rename too.

It should not. In Claude Managed Agents (beta), a multiagent session lets a coordinator agent hand work to subagents that run in separate threads, and a small single-step task is a poor fit for it. Every delegation costs a round-trip and a re-briefing. The subagent sees none of the coordinator's conversation, so the path and the new title must be written out again, and its report arrives only in a later coordinator turn.

The agent should rename the file itself. If it also coordinates larger jobs, its `system` prompt should state what is too small to be worth delegating.